Halfway through debugging a data pipeline, Wen decides the problem needs a higher setting than the one she started with. She goes to raise it, and Claude Code stops to ask whether she really wants the change. She wonders what could be at stake.

The setting is the effort level, and the stake is the prompt cache, which spares the API from reprocessing her history on every turn. On most models each effort level has its own cache, so changing it mid-session makes the next request read the entire conversation history with no cache hits. Claude Code asks for confirmation first while the cache is still warm, meaning it hasn't expired from inactivity.

Choosing effort at the session's start avoids this. Fable 5.1, Opus 5.5, Sonnet 5.5 (each and later) and Haiku 5.5 can keep the cache, depending on her setup.